# How to stop user-installed mods in Claude Code

Mods are plugins that run code inside Claude Code. These steps make the built-in guard, a policy mod that loads before users' mods, refuse the mods that users bring.

**1. Add the option to managed settings.** Put `allowManagedModsOnly` under `pluginConfigs`, keyed by `cc-plugin-sec-default@builtin`:

```json
{
  "pluginConfigs": {
    "cc-plugin-sec-default@builtin": {
      "options": {
        "allowManagedModsOnly": true
      }
    }
  }
}
```

Claude Code ignores this option in user, project, local, and `--settings` files, so a value someone writes there doesn't displace yours.

**2. Deliver it.** As a file or through MDM, the option behaves identically on Amazon Bedrock, Google Cloud's Agent Platform, and Microsoft Foundry. If you deliver it from the claude.ai admin console instead, check platform availability for that route separately.

**3. Test it on a user's machine.** Start Claude Code with a directory that holds a mod:

```bash
claude --plugin-dir ./first-mod
```

The mod's hooks should not run. Look in the transcript and the debug log for the guard's message, which names both the mod and `allowManagedModsOnly`. A missing message means you should check that the policy is in force on that machine.

**4. Tell users what changes.** The guard now refuses a mod in a plugin that only the user enabled, a mod loaded with `--plugin-dir`, and a mod Claude wrote during a session.

**5. Tell users what stays.** Hooks in their settings files, hooks in plugins' `hooks/hooks.json`, status lines, and `/goal` all work as before. Mods built into Claude Code, such as `AGENTS.md` support, keep running, and each has a switch of its own.